Usage on Claude Models on Google Cloud (Anthropic managed) is billed in Claude Consumption Units, and the same unit shows up on Claude Platform on AWS. On the AWS offering, an agent session produces token charges and runtime charges, and each converts to Claude Consumption Units at the standard rate. Those two kinds of charge correspond to tokens and session runtime, the two billing dimensions of Claude Managed Agents.